# Flashcards: availability, retention and control of Managed Agents sessions

Cover each answer and test your recall of Claude Managed Agents.

**Which beta header does Managed Agents require?**
`managed-agents-2026-04-01`.

**Do you have to turn on the session viewer, the Claude Console view of an agent's activity?**
No, it is always on for Managed Agents.

**Where is the viewer offered, and at what stage?**
On the Claude API and on Claude Platform on AWS, in beta on every model.

**Is Managed Agents eligible for zero data retention (ZDR)?**
No, apart from self-hosted Managed Agents under Legacy ZDR.

**Is any Managed Agents sub-feature eligible for HIPAA?**
None is; the ineligibility covers all of them.

**Which endpoints do these data-handling terms apply to?**
`/v1/agents`, `/v1/sessions` and `/v1/environments`.

**How long does a session transcript last?**
Until you delete it, since sessions are stateful resources.

**An agent behaves strangely. Why examine its tool results?**
Tool failures often account for unexpected behavior.

**Where does the Console show how often a tool failed?**
In the session viewer's Inspector panel, on the **Tools** tab, which reports failures for each tool.

**What should you use to limit a session's spend?**
A session budget, a hard dollar cap enforced at public list rates. It takes the place of polling usage and stopping the session from your own code.

**What happens when the list cost reaches that cap?**
The platform, which prices consumption continuously, pauses each thread before that thread's next model request.